An editor at a children's story app asks for the latest draft conversation as readable text. What the developer has on screen is an interactive view of event objects, which is no use for an email.

Three flags on the `ant` CLI's `ant beta:sessions:events list` print a Claude Managed Agents session's messages as plain text:

```bash
ant beta:sessions:events list \
  --session-id session_01JZCh78XvmxJjiXVy3oSi7K \
  --type user.message \
  --type agent.message \
  --transform 'content.0.text' \
  --raw-output \
  --format auto
```

`--format auto` overrides the interactive explorer, which list commands open by default in a terminal. `--transform 'content.0.text'` selects the text of each message's first block, and `--raw-output` prints that text without quotes.

The transform reads the first block only. If a message has several blocks, the later ones are missing from what the editor receives.